**One script and one async service, both showing Claude's text live**

*Hello! I maintain a plain batch script and a separate async service, and both should display Claude's words as they come in. Can you show the two Python versions next to each other?*

Both versions read `stream.text_stream`, which the Anthropic Python SDK fills with Claude's text one piece at a time. Calling `print(text, end="", flush=True)` displays each piece on arrival.

Synchronous:

```python
with client.messages.stream(
    model="claude-opus-5-6",
    max_tokens=64000,
    messages=[{"role": "user", "content": "Describe a lighthouse"}]
) as stream:
    for text in stream.text_stream:
        print(text, end="", flush=True)
```

Async:

```python
async with async_client.messages.stream(
    model="claude-opus-5-6",
    max_tokens=64000,
    messages=[{"role": "user", "content": "Describe a lighthouse"}]
) as stream:
    async for text in stream.text_stream:
        print(text, end="", flush=True)
```

Three things differ: the async client, `async with` in place of `with`, and `async for` in place of `for`. The request arguments are identical.